Every time a hobbyist tweaks his newsletter-archiving rule, he stops the server, starts it again and refreshes the list of rules in his interface.

The email-agent demo in Anthropic's claude-agent-sdk-demos repository has a method that reacts to edits while the process runs. Listeners are the demo's TypeScript scripts that respond to email events, and `ListenersManager.watchListeners(onChange)` watches their directory, `agent/custom_scripts/listeners`, with `watch` from `fs/promises`:

```typescript
const watcher = watch(this.listenersDir);

for await (const event of watcher) {
  if (event.filename?.endsWith(".ts")) {
    const listeners = await this.loadAllListeners();
    onChange(listeners);
  }
}
```

Whenever a file ending in `.ts` changes, the manager reloads all listeners with `loadAllListeners()`, not only the edited one. It then calls `onChange` with the new array of `ListenerConfig` objects, which he can use to update his interface. Changes to files with other extensions do not trigger a reload.